Sentry is a tool for debugging broken code and misbehaving agents, and Pydantic Logfire provides production-grade AI and general observability. Anthropic includes both among the partner platforms that receive Claude OpenTelemetry traces. The Claude API and the Anthropic SDK generate those traces for Messages API requests, tool uses, and Managed Agents sessions, and they can be used to debug failed or slow requests and to track token spend and latency.